Luis teaches an evening course on language models and is writing the setup checklist for his students. They will fine-tune models and query datasets from inside Claude Code, and he wants to know what each student must have ready before the first session. The Hugging Face Skills plugin, which they plan to use, has a stated prerequisite: it requires a Hugging Face account with an HF_TOKEN for authentication. The plugin performs Hugging Face Hub operations through the hf CLI, the Hub's command-line tool, and the token is what it authenticates with. Luis therefore puts two items on the checklist alongside installing the plugin. The first is to have a Hugging Face account, and the second is to have an HF_TOKEN for it. With both in place, students meet the listed requirement for trying commands such as /hugging-face-datasets.